When you drive a Claude Code session from your phone or a browser and the code still executes on your own computer, with file access also staying there, you are using Remote Control. What you see at claude.ai/code or in the Claude app is only a view of the local session, where Claude is running the whole time. Two conditions follow from this design: leave the computer on, and don't stop the `claude` process while you want to work remotely.